**I'm cleaning up a bunch of old project channels in Claude Tag. Before I run the delete call, what exactly disappears, and is there an undo?**

There is no undo. Calling the beta Claude API endpoint `DELETE /v1/organizations/claude_tag/slack_channels/{id}` deletes data in two stages.

At once, it deletes the channel's stored settings and its Bundle Targets.

Afterward, in the background, it deletes:

- the channel's sessions and their transcripts
- its memory
- its routines
- the artifacts published from it

Nothing from either stage can be restored. Check each `slch_` identifier on your cleanup list before you send the request, since a removed channel's transcripts, routines and published artifacts are lost along with its settings.